**What the `write:connector_requests` scope is needed for**

An Admin API key that carries the `write:connector_requests` scope is the credential for stopping members of a Claude Enterprise organization from asking for a directory connector. An administrator preparing a key for that job should check both the key type (Admin API) and the scope. The call that accepts this credential is `POST /v1/organizations/connector_request_blocks/{directory_connector_id}`, named Set Connector Request Block, from the Claude API's beta Connectors API.